**The MCP server is tunneled, but sign-in still fails**

A route to the MCP server is not enough when the identity provider behind it lives only on the company network. In that case Claude has no way to call the OAuth authorization server, so Claude Enterprise members cannot finish signing in. The remedy is to set up OAuth sign-in through the MCP tunnel, which sends Claude's authorization server calls through the tunnel too. A public authorization server needs none of this, provided its published endpoint URLs are public and it has no source-IP allowlist that shuts Anthropic out.